**Tool access in a Claude chat**

**Tool access** changes when Claude loads connector tools, the actions it can take in linked services, in a chat you have already started. Select **+** in the message box, find **Tool access** under **Connectors** or under **Plugins > Connectors**, and select an option. The options carry different names here than in the **Connectors in new chats** menu of **Settings > Capabilities**:

* **Load tools when needed** corresponds to **Only when a chat needs them**
* **Tools already loaded** corresponds to **At the start of every chat**